**Q: Using Opus 4.6 in Claude Code. I asked it to replace a config file completely and the write errored out. Why would it need the old contents?**

With Claude Opus 4.6, that read is mandatory. Claude Opus 4.6, Claude Haiku 4.5, and older models always have to read an existing file before Claude Code's Write tool will overwrite it. A Write to an existing file that hasn't been read fails with an error, even when the plan is to replace everything.

The read has to happen in the current conversation. Have Claude read the config file first and then write it. Viewing the file with the Bash tool can also satisfy the requirement, under the same rules that apply to the Edit tool.